Getting the needed output on the first try, instead of spending several exchanges clarifying intent, is the payoff that Anthropic attributes to a well-built prompt. Reaching it depends on how a person words the query, sets the style, supplies context and steers the model's behavior. In its claude.com article "Best practices for prompt engineering for 2026," Anthropic names this craft of structuring instructions for better AI model outputs prompt engineering.